Omar is building an internal admin page with a button that retires an MCP tunnel. His list shows friendly names such as "staging", and his first draft puts that name into the request URL.

The Archive Tunnel endpoint of the Claude API identifies the tunnel by its ID. It takes one path parameter, `tunnel_id`, a string in the form `tnl_...`, placed in `POST /v1/tunnels/{tunnel_id}/archive`. Omar changes the page so that each row stores the `tnl_` ID and the button builds the URL from it, while the friendly name is kept for display.

He also adds a confirmation dialog, because archival is irreversible. The backend sends the required `anthropic-beta: mcp-tunnels-2026-06-22` header, as the Tunnels API is a research preview that may change without a deprecation period.